**`invocation_count`** in the Claude API's beta Get Skill Usage endpoint (`GET /v1/organizations/analytics/skills`) gives the total number of times a skill was invoked on the requested day. It measures uses, while `distinct_user_count` measures users. The value is null when invocation reporting is not enabled for the organization. Daily values can be added to get total uses over a period, and date-range rollup mode, requested with `starting_date` and `ending_date`, returns that sum directly. Access requires a Claude Enterprise plan and an API key with the `read:analytics` scope.